**Q: Response headers from a Claude API call in Java. How?**

Insert `withRawResponse()` just before the HTTP method call. In the Anthropic Java SDK, that prefix gives you access to the HTTP headers, the status code and the raw response body, and it works on any HTTP method call. Expect a different return type: the call produces an `HttpResponseFor<Message>` instead of a plain `Message`, so the variable that receives it has to change too.

```java
import com.anthropic.core.http.Headers;
import com.anthropic.core.http.HttpResponseFor;
import com.anthropic.models.messages.Message;

HttpResponseFor<Message> response =
    client.messages().withRawResponse().create(params);

Headers headers = response.headers();
```

Here `client` is your `AnthropicClient`, and `params` is the same `MessageCreateParams` object that you would pass to an ordinary `create` call.